**The API returned no error when I attached a late async result to a `pause_turn` response. So that's allowed?**

Accepted, yes, but avoid it. In the Claude Messages API, a `pause_turn` response with an unfinished server tool or MCP connector call should go back as it is, with no `user` message following it. The API runs the unfinished call on that request.

A late result is output delivered afterward for an earlier async tool call. If one travels with the paused response, Claude might take it for text inside the other tool's output, mention that to the user, and wait. Keep the late result in your application until a response arrives that isn't paused, and send it after that one.